**Tool reference: Lightbringer plugin for Claude**

The Lightbringer plugin, which handles patent and invention management inside Claude, exposes 17 tools. Sorted by the words in their names, they fall into three groups.

| Group | Count | Tools |
|---|---|---|
| Inventions | 8 | `create_invention`, `get_invention`, `get_invention_feedback`, `get_invention_template`, `list_inventions`, `submit_invention`, `update_invention`, `validate_invention` |
| Reviews and comments | 5 | `list_reviews`, `get_review`, `respond_to_review`, `add_comment`, `reply_to_comment` |
| Remaining tools | 4 | `search`, `fetch`, `check_task_status`, `whoami` |

Inventions make up the largest group, with just under half of the total. Three of its names begin with `get_`, covering an invention, its feedback, and the template. One is `list_inventions`, and the other four start with the verbs create, submit, update, and validate.

Among the five review and comment tools, three names mention reviews and two mention comments. The last four tools, `search`, `fetch`, `check_task_status`, and `whoami`, name neither inventions nor reviews.

**Access.** The plugin's marketplace listing states: "Access is scoped to your authenticated Lightbringer organisation via OAuth, with separate read and write consent." OAuth is the authorisation protocol involved. The boundary of access is the organisation that the user authenticated with, and consent to write is given separately from consent to read.